Vendor bills go to `ap-processor` and a web form inquiry goes to `speed-to-lead` in an illustrative morning inbox summary, under a heading called "Handed off." That heading follows three others: "Needs you" for the owner's own actions, "Drafted and waiting" for replies to approve, and "Handled" for counted routine mail. The summary, built around a fictional business, is the worked example in the triage rules of the inbox-manager skill in Anthropic's Small Business plugin.